`/zrbackground/files` and `/zrdigitalsignage/files` are the file endpoints of the Zoom Rooms Content API, and both sit outside the `/rooms` prefix. The Rooms reference in the Zoom plugin for Claude (anthropics/knowledge-work-plugins) lists `POST` and `PUT` on each. On the first path they add and update background image library content. On the second they add and update a digital signage image or video.

```
POST /zrbackground/files       AddZoomRoomsBackgroundImageLibraryContent
PUT  /zrbackground/files       UpdateZoomRoomsBackgroundImageLibraryContent
POST /zrdigitalsignage/files   Adddigitalsignageimageorvideo
PUT  /zrdigitalsignage/files   Updateadigitalsignageimageorvideofile
```